Tomás, a backend developer, sees his pull request sitting in the GitHub merge queue while its approval check is still running. A few minutes later the check finishes without passing, and he asks whether something let the pull request in by mistake.

The check belongs to Claude Approvals, which reports who must approve a pull request according to a policy file in the repository. Approvals doesn't control entry to the queue. GitHub's own rule decides that, normally after the pull request's required checks pass, but a pull request can also enter while the **Claude Approvals** check is still running.

Since the check didn't pass afterward, Tomás should remove the pull request from the queue. Leaving it there is risky because Approvals doesn't evaluate the commits a merge queue creates; it normally marks them as passed with the title **Stamped for merge queue**.